**Q: Is there a Claude plugin for working with AppTweak's API while I code?**

Yes. The Claude marketplace lists a plugin called AppTweak API, and it is made by AppTweak itself. It does two things for you from inside your coding agent: it lets you explore the AppTweak API documentation, and it lets you execute API requests. In practice, you can look up how the AppTweak API works in the docs and then run a request against it, both from the coding agent you are already using. The plugin's listing has an "Add to Claude" button for adding it.